**If I pause Claude Tag DMs for a few days and turn them back on, do members without a Claude account get those days back?**

No. The 7-day limit on organization-billed DMs keeps counting while the control is off. It runs from the member's first DM billed to your organization, so a member's 7 days can run out during the pause.

This holds for the controls that stop these Slack DMs: the restriction toggle, **Allow direct messages**, and the workspace's **Enable Claude Tag in this workspace** or **Respond in all channels** (**Respond in channels**) switch. Once you restore the control, a member who hasn't reached any limit on time, spend, or sessions can use Claude in DMs again, and their daily briefs resume.